**What schema and beta header do I need to enable Claude's memory tool?**

I assumed I'd have to define an input schema like I do for my own tools, and probably send a beta header too.

**Answer:** You need neither. To turn on the memory tool in the Claude API, add this one entry, shown in Python, to the tools list in your agent's requests:

```python
{"type": "memory_20250818", "name": "memory"}
```

Nothing else in the request is required to switch it on. Unlike a tool you define yourself, the memory tool, which lets Claude save notes in files outside the conversation, takes no input schema and no beta header. You do still have to write the code that carries out Claude's memory commands, since the tool saves nothing by itself.